**`--format json` for an MCP Inspector load-test summary**

`--format json` tells an MCP Inspector command-line load test (a run started with `--load`) to print its summary on stdout wrapped in an envelope, `{ "result": … }`. This differs from what happens when no `--format` is passed and stdout is a pipe or a file: in that case the summary is printed bare, as pretty-printed JSON with no wrapper, which keeps scripts written against earlier releases working. Passing the flag makes the choice of output shape explicit.

```bash
mcp-inspector --cli <server> --method tools/call --tool-name search \
  --tool-arg query=mcp --load --format json
```